The cadence of the `ip-renewal-watcher` agent is affected by the user's typical monthly load of IP work, such as clause reviews, portfolio actions, enforcement matters and clearance requests. That figure does not change the posture questions, and it is stored in the practice profile as context rather than as a gate. The rough volume is asked for once, by the `cold-start-interview` skill of the ip-legal plugin in Anthropic's claude-for-legal repository.